Aisha, a platform engineer, is about to run the airline benchmark exercise from Anthropic's "Picking the Right Model" workshop. She expects to spend the first part of the session choosing tasks and digging through unfamiliar code to find where model settings are passed.

The `eval-audit-and-sweep` skill already carries that knowledge in its companion file for Sierra's tau2-bench, `references/tau2-bench.md`. The file tells Claude which 20 stratified airline `--task-ids` to use. It also tells Claude exactly where to patch `llm_agent.py` to inject `thinking` and `output_config.effort` via environment variables; these correspond to the extended thinking and effort settings that the sweep varies. Aisha therefore only needs the short workshop prompt in Claude Code:

> Use the eval-audit-and-sweep skill. Skip the audit for now and do a sweep for this eval (taubench airline).